Spring cleaning is planned at a landscaping franchise: a script will drop every Claude add-on in Slack that nobody has mentioned lately, and its author assumes that a mistake can be fixed by rerunning it with the old list.

That assumption is unsafe. The script would remove plugins from Claude Tag Bundles, which give Claude tools in Slack, using the Claude Tag API, a beta for Claude Enterprise organizations only. Removal can be hard to undo. The API can't add some removed plugins back; a plugin that's limited to a group of members is one example. Organizations with restricted changes, which include ones that store data outside the US, might be unable to add any back.

Before running it, the author checks whether the franchise has restricted changes and confirms each candidate with its team, especially group-limited plugins.